# `permissions.defaultMode` in a `resolveSettings()` snapshot

`permissions.defaultMode` is returned as-is from every settings tier by `resolveSettings()`, the alpha TypeScript Agent SDK function that previews effective Claude Code settings. As a result, the snapshot can contain `'auto'` or `'bypassPermissions'` taken from project or local settings. A live `query()` session ignores those two values when they come from project and local settings, so the snapshot and the session can disagree.

```typescript
import { resolveSettings } from "@anthropic-ai/claude-agent-sdk";

const { effective } = await resolveSettings();
console.log(effective.permissions?.defaultMode);
```